Creating, inspecting and removing files in Zoom Docs involves OAuth permissions that come in pairs, according to the granular scopes reference in the Zoom plugin for Claude (anthropics/knowledge-work-plugins). A new file is listed with `docs:write:file` and `docs:write:file:admin`; reading metadata with `docs:read:file` and `docs:read:file:admin`; changing metadata with `docs:update:file` and `docs:update:file:admin`; listing children with `docs:read:list_children` and `docs:read:list_children:admin`; deletion with `docs:delete:file` and `docs:delete:file:admin`. These endpoints make up Docs File Management.